Claude Console and AWS Marketplace split the account tasks of a Claude Platform on AWS customer. The Claude Console (https://platform.claude.com/), entered by signing in through the AWS Console, displays usage, cost, and workspaces. AWS Marketplace (https://aws.amazon.com/marketplace) handles management of the subscription and billing. The split mirrors the service itself, which Anthropic operates and AWS invoices.